A ticket-sales site saw its Claude-powered help widget surge during a concert release. The on-call developer wants a minute-by-minute chart and first drafts a query for the whole week with no end time.

Per-minute data comes from `time_bucket_width=1m` in the Usage and Cost Analytics API (beta), which splits results into UTC buckets. Two rules change his draft. `ending_at` is required whenever `time_bucket_width` is set, whether to `1m`, `1h`, or `1d`. With `1m`, a request can span at most 24 hours. He narrows the query to the release day in the Python SDK:

```python
client = anthropic.Anthropic()

rows = client.beta.organization.analytics.usage.list(
    starting_at="2026-09-01T00:00:00Z",
    ending_at="2026-09-02T00:00:00Z",
    time_bucket_width="1m",
    order_by="time",
)

for row in rows:
    print(row.starting_at, row.usage.requests)
```

A full week at this resolution takes seven such calls. Minutes without usage produce no rows.